When every customer of an MCP server has a separate hostname, such as `{tenant}.mcp.example.com`, the developer doesn't submit one Claude connector listing per customer. One submission to the Anthropic Directory handles all tenants, and people type in their own server URL at the moment they connect. The listing has to receive the **Verified** label first, because without that label it can't be published. This kind of entry is a directory listing with a URL pattern, used for per-tenant URLs.